A recent graduate named Tomás has a bar exam ahead of him and a pile of practice questions with no order to them. He also doesn't want to spend evenings on essay subjects that his jurisdiction doesn't test.

Anthropic's law-student plugin, part of claude-for-legal, handles both concerns with two answers from its setup interview, `/law-student:cold-start-interview`. In Part 1, Claude asks for the bar jurisdiction and the target date, if they are known. Both go to the skill `/law-student:bar-prep-questions`.

The date anchors the calendar: that skill schedules MBE question sets and essay practice by working backward from the exam. The jurisdiction acts as a filter, limiting the practice to that jurisdiction's essay subjects. To get this, Tomás runs the interview and states where and when he plans to sit the exam.